**Q: I'm on call a lot and curious: Anthropic built a Claude agent for incident response. What was it given access to?**

Three tools, according to Deputy CISO Jason Clinton. The agent had read-only access to Anthropic's production logs, which contain no PII (personally identifiable information). It had Slack access to open the incident channel and run the process. It could also draft a Google Doc for the postmortem after the incident was resolved. Anthropic started this work more than a year before Clinton wrote his CISO's guide to agentic AI. He describes incident response as tedious, documentation-heavy and fast-moving, but says the majority of it can be automated given the right context about the production environment codebase.